**Check the tool's definition before answering "still running"**

Before telling Claude that a call is in progress, or sending a follow-up result for a call already answered once, confirm two things about the tool behind the call: it is a custom tool, and the current request defines it. The Claude Messages API rejects the request with a 400 `invalid_request_error` if either condition fails. The limit covers every `tool_result` block that sets `status: "running"` or comes after an earlier result of the same call.